**How is Skill data handled, and which endpoints does that cover?**

*I'm writing up our integration notes for Claude Platform. What should the data handling row say for Agent Skills?*

Record Agent Skills as not eligible for zero data retention (ZDR) and not eligible for HIPAA. Skill data, meaning Skill definitions and execution data, is retained according to Anthropic's standard data retention policy. Two endpoints are covered: `/v1/skills`, and `/v1/messages` when the request uses `skills`. The second one is easy to overlook. The status applies to a Messages API call that uses a Skill just as it applies to calls made against the Skills endpoint, so list both in your notes.